# Setting up your personal Claude Code configuration on a machine

Claude Code stores configuration such as instructions, settings, skills and subagents in `.claude` directories. Each project has one, and `~/.claude/` in your home directory is the global version that covers you in every project on that machine. This checklist walks through the personal side.

1. **Write `~/.claude/CLAUDE.md`.** It loads at session start in all projects, together with the project's own `CLAUDE.md`. Limit it to universal preferences like response style, commit format and personal conventions, because Claude may follow either file when the two disagree.
2. **Fill in `~/.claude/settings.json`.** Its format matches a project's `settings.json`, covering permissions, hooks, model and environment variables. Allow rules, a preferred model and a notification hook are typical entries that you would want everywhere.
3. **Adjust shortcuts.** Run `/keybindings` in a session, which creates `~/.claude/keybindings.json` or opens it if it exists. The file rebinds keyboard shortcuts in the interactive CLI, and edits are hot-reloaded. Look through the reserved shortcuts before you settle on a key.
4. **Check themes.** Claude Code reads `~/.claude/themes/` when a session starts, hot-reloads it as files change, and shows its themes in `/theme`.
5. **Know about `~/.claude.json`.** This file sits beside the `~/.claude/` directory rather than inside it. It holds account details, trust decisions for each project, personal MCP (Model Context Protocol) servers and UI toggles. Claude Code reads it at session start and writes back to it when you trust a project folder or change a global config option in `/config`.